**New to this: if I restart the conversation from my own summary and keep no old turns, do I need to worry about thinking errors?**

No. Put your summary and the next instruction together in one user message and send only that. Such a request carries no earlier thinking blocks, so nothing can fail the prefix check, the test that Claude models with preserved thinking (such as Claude Fable 5.1) use to match returned thinking to the conversation it came from.

```python
history = [
    {"role": "user", "content": my_summary + "\n\nWhich day should the release go out?"}
]
```

In this Python example, `my_summary` is the text your code wrote. Thinking that Claude produces from that point on is valid. Trouble with a client-written summary arises when you also keep turns with thinking after it.